Your bucket's status is the first thing to check when customer-owned Amazon S3 storage stops working in Enterprise Frontier Safeguards (EFS, in beta). The fix then depends on what changed. Removed IAM roles have to be restored exactly as they were. A disabled KMS key has to be enabled, and a scheduled key deletion canceled, with the key enabled afterward. If an AWS organization policy now keeps Anthropic out, add Anthropic's AWS account to it. A workspace with a customer-managed key follows the separate procedure for a key that stops working.